**Case study: one GitHub agent, many users (Claude Managed Agents, Ruby SDK)**

A small team building an issue-triage tool wanted a single agent that every customer could use with a personal GitHub credential. Claude Managed Agents (beta, reached through `client.beta`) separates the parts needed for that.

The agent names the MCP server, a tool server reached by URL, and switches on its tools. The declaration holds no authentication:

```ruby
agent = client.beta.agents.create(
  name: "Issue Triage",
  model: :"claude-opus-5-6",
  mcp_servers: [{type: "url", name: "github", url: "https://api.githubcopilot.com/mcp/"}],
  tools: [{type: "mcp_toolset", mcp_server_name: "github"}]
)
```

The team ran this once during setup and stored the result, since agents are persistent and `agents.create` does not belong in the request path.

Credentials went into vaults. A vault holds credentials for the MCP server URLs that the agent declares, and a session attaches it at creation. For each customer the team opened a session with that customer's `vault` in an existing `environment`:

```ruby
session = client.beta.sessions.create(
  agent: {type: "agent", id: agent.id, version: agent.version},
  environment_id: environment.id,
  async_tools: {type: "enabled"},
  vault_ids: [vault.id]
)
```

Two details in this call came up in review. The `agent:` value is a typed hash that gives the ID and the version together, an alternative to passing `agent.id` alone. And `vault_ids:` takes an array even for one vault, which means a session whose credentials are spread over several vaults can list them all.

The connection therefore has three parts: the `mcp_servers` entry, the `mcp_toolset` entry with the matching name `"github"`, and the session's `vault_ids`.